**No `office_agent.*` metrics on our OTEL collector. Misconfigured?**

Your configuration is probably fine. Claude for M365, the Claude add-ins for Excel, PowerPoint, Word, and Outlook, does not send metrics to custom OpenTelemetry collectors at all. The `office_agent.*` counter namespace routes to Anthropic only, so those counters will not reach your endpoint. Your collector gets spans and log records instead. A single counter has a counterpart in that data: token usage, which appears on spans as the `office_agent.token.usage` span event. If you want token figures in your own observability platform, read them from that event. The other counters do not appear in the spans.